Every morning at six, Owen wants a market briefing produced by the research agent he wrote with the Claude Agent SDK in Python. He currently keeps a web server running all day and has a scheduled script post one question to it. Nobody ever sends a follow-up.

This job has the shape of an ephemeral session: one prompt, one process, exit. It is pattern 1 among the Agent SDK's hosting patterns and tier 1a in the Claude Cookbook's "Hosting your agent" notebook, which is the Docker tier without a server.

Owen can drop the always-on server. He runs the agent's container directly from cron, it handles the single prompt, and the process ends. If briefings later arrive as queued jobs, a queue worker can start the container in the same way, on any host.